**Reporting by tag without any tagged projects**

An organization doesn't have to tag its claude.ai projects before it reports on tagged chats and sessions. It does need three things that a report by project tag also requires: access, a tag key and an Analytics API key. Those shared prerequisites, with tagged projects left optional, apply to the Usage and Cost Analytics API report with chat and session tags, available in beta to eligible Claude Enterprise organizations.